A help desk technician receives a ticket from someone in finance: "The model I pick in Claude.ai is missing when I use Claude in my spreadsheet. Is the install broken?" The technician is about to suggest a reinstall.

A shorter list is expected. Claude for M365, the family of add-ins that includes Claude for Excel, offers a curated subset of the Claude models: the ones that work best for Office tasks. The list in the add-in can therefore be shorter than the list in Claude.ai.

A second filter applies as well. The organization's model access settings carry over, and a model appears in the add-in only if the user's role permits it. The technician should check those settings for the user's role. Organizations that connect through Amazon Bedrock, Google Cloud Vertex AI, Microsoft Foundry, or an LLM gateway get their models from that platform and the admin's configuration instead.